`MAX_TOKENS` is set to 10000 in the Rust MCP (Model Context Protocol) client tutorial, docs version 2026-07-28, which sends its queries to the model `claude-haiku-5-5`. That model may think before it answers, and the Messages API parameter `max_tokens` caps the thinking and the reply together. The value therefore has to leave room for both parts.

```rust
const MODEL_ANTHROPIC: &str = "claude-haiku-5-5";
const MAX_TOKENS: u32 = 10000;
```